**Case notes: two organizations that prepared before rolling out Claude Code**

Anthropic's May 2026 article "How Claude Code works in large codebases" describes two unnamed organizations that each put a piece of infrastructure in place ahead of a rollout.

**Case 1: a large retail organization.** The retailer built a skill, a package of instructions for a specific kind of task, that connected Claude to its internal analytics platform. Business analysts could then pull performance data without leaving their workflow. The organization distributed the skill as a plugin before the broad rollout to the business.

A plugin is a single installable package that bundles skills, hooks and MCP configurations. Anthropic presents plugins as the answer to a problem of large codebases, where good setups can stay tribal. A new engineer who installs the plugin on the first day immediately has the same context and capabilities as colleagues already using Claude. Managed marketplaces can carry plugin updates across the organization.

**Case 2: an enterprise software company.** This company deployed language server protocol (LSP) integrations org-wide before its Claude Code rollout. Its specific aim was to make C and C++ navigation reliable at scale.

Most IDEs used on large codebases already run an LSP, which powers "go to definition" and "find all references." Surfacing it to Claude brings symbol-level precision. Claude can follow a function call to the place where it is defined, trace references from file to file, and distinguish functions that share a name across different languages. When LSP is absent, Claude matches patterns in text and can end up at the wrong symbol. For codebases written in several languages, Anthropic calls LSP one of the highest-value investments.